Enforcement of the preserved-thinking check on the Claude API produces a 400 error unless the caller asks for something else. Each `thinking` block carries a `signature` recording the top-level `system` prompt, the set of `tools` and every message that came before it. When a replayed block no longer matches that record and the check is enforced, the request fails. This applies to models with preserved thinking: Claude Fable 5.2, Claude Mythos 5.2, Claude Fable 5.1, Claude Mythos 5.1, Opus 5.5+, Sonnet 5.5+ and Claude Haiku 5.5.